# Tool policy in third-party deployments of Claude Desktop

In a third-party (3P) deployment, Claude Desktop works with the organization's own model provider, and administrators govern tools through device management. Two connector tool settings, `blocked` and `ask`, changed in v5.11492.0 (2026-11-12). Both changes cover connectors that the app itself connects to.

The first concerns how quickly a block applies. From that version, setting a connector tool to `blocked` through device management took effect with no restart. Sessions that are already open refuse the tool at the app's next configuration check, which runs every 10 minutes by default.

The second concerns approval prompts. In Auto and bypass modes, a tool set to `ask` began showing the prompt whichever way the policy identifies its connector, by name or by URL. An unattended scheduled run gets no exemption: the tool does not run unless a person approves it.

Names need care as well. The release updated the help for `orgPluginSettings` and `managedMcpServers` to say that a plugin server's name must be written exactly as the plugin declares it, capitals included. A server that a plugin declares as `BuildTools` should therefore appear as `BuildTools`, not `buildtools`.

Individuals gained a control of their own. Web search and Web fetch were added under Connectors in the + menu and in Customize > Connectors, and each person can set either one to Always ask or Blocked. These personal choices can't loosen `builtinToolPolicy` or `disabledBuiltinTools`, so what an administrator set in those two keys still holds. On Bedrock, the list contains Web fetch alone.